Creating or retrieving a Zoom Doc over MCP (Model Context Protocol) is not a job for the main Zoom MCP server in the partner-built Zoom plugin for Claude. The plugin's `zoom-mcp` skill routes such requests to a second bundled server, built specifically for making and fetching Zoom Docs. That server runs at `mcp.zoom.us` and is named `zoom-docs-mcp`.